**Sample ticket to an Okta administrator: enabling Claude API access**

**Purpose:** Our nightly report job will call the Claude API through Workload Identity Federation (WIF), where an Okta-issued token is exchanged with Anthropic for a short-lived access token. The Okta work has two parts: a service application and an authorization server configuration.

**Part 1: service application**

- Please create an app integration of type **API Services** (OIDC, machine-to-machine) and send us the Client ID that Okta generates.
- We want a keyless setup. Choose **Public key / Private key** (`private_key_jwt`) for client authentication and register the public JSON Web Key (JWK) attached to this ticket. A client secret would be acceptable only if our environment could store it securely.

**Part 2: authorization server**

Either configure the default authorization server or create a new custom one. It needs the following:

- **Audience:** `https://api.anthropic.com`. Access tokens must carry this as their `aud` claim, since Anthropic validates `aud` against that fixed value and the name is not ours to pick.
- **Scope:** at least one that the service app can request. We suggest `anthropic.access`. Without a granted scope in the request, Okta turns down the `client_credentials` call.
- **Access policy:** a policy with at least one rule that permits our service app to request that scope.
- **Custom claim (optional):** this is needed only if we match tokens on something besides the Client ID. In that case we will ask you to add a claim to the access token under the server's **Claims** tab. Our Anthropic federation rule, which decides which tokens are accepted, would then match it through its `claims` map or a Common Expression Language (CEL) `condition`.